**Letting Claude run its own Python through the Messages API**

Some applications need Claude to do more than write a script: they need the script run and the answer based on its output. For that, Claude needs somewhere to execute Python and a way to see what gets printed. Anthropic supplies this as a container on its own infrastructure, where Claude writes the code, runs it and responds from the printed results. In the Messages API this feature is the code execution tool.